**We finished moving Google Workspace to our new domain and Claude SSO works fine. Can I clean up by deleting the old email addresses?**

Keep them as aliases. Claude still sends account emails, such as data export codes, to the old address. The email address on an existing Claude account can't be changed, so accounts you preserved through the domain change remain on the old addresses even though users' primary Google emails are new.

Leave the rest of the setup alone too: the old domain stays verified in Claude, and the Claude SAML app keeps using your custom user attribute for both the `email` attribute and Name ID. This applies to domain changes done without Google directory sync (SCIM).